**One turn of a time-aware agent**

In the Claude Cookbook's multi-agent latency notebook (Python, Messages API, default model `claude-fable-5-1`), a single coroutine named `run_agent` drives every agent, whether it is the lead or one of the helpers the lead spawns. Each turn starts with the clock. When the `show_clock` flag is true, `stamp_elapsed(messages, clock)` appends the team's elapsed time to the newest user message immediately before the request goes out, and the line is saved to the run's log as a `[clock]` entry. The log also holds `[task]` and `[report]` entries, so it records what each agent was shown.

```python
if show_clock:
    line = stamp_elapsed(messages, clock)
    log(hub, clock, name, f"[clock] {line}")
resp = await client.messages.create(
    model=MODEL,
    max_tokens=16000,
    system=system,
    tools=tools,
    messages=messages,
    cache_control={"type": "ephemeral"},
    output_config={"effort": EFFORT},
    **({"metadata": {"user_id": USER_ID}} if USER_ID else {}),
)
```

The top-level `cache_control` switches on automatic prompt caching. Because the clock line goes at the tail of the conversation, the earlier content is normally still a cache hit on the next call. `output_config` carries the effort setting, and `metadata` is sent only when a user ID has been set.

The output limit is 16000 tokens because the SDK rejects large non-streaming requests; an agent that needs more room has to stream.

After the response arrives, the loop decides whether the agent is done. It is finished if `stop_reason` is anything other than `tool_use`, or if the content has no `tool_use` blocks. An agent that ran into the output limit stops with `max_tokens`, and its final text gets a prefix with its name, such as `[lead hit max_tokens; answer truncated]`. Without that label, a cut-off answer would look like a fast run.